The Code Modernization plugin for Claude Code counts modernization outcomes in its telemetry. `rules` and `p0` are business rules found and the critical ones among them; `rev_ok` and `rev_wrong` are rules a person confirmed or marked wrong. `eq_cases`, `eq_diff` and `eq_appr` cover old-versus-new comparison cases run, differences or missing outputs nobody approved, and differences a person approved. `v_proven`, `v_partly` and `v_not` count modules judged PROVEN, PARTLY PROVEN and NOT PROVEN, while `sec_crit` and `sec_high` count critical and high security findings.